The last successful request is, as a rule, where a running Claude API conversation gets its `system`, `tools` and opening message after a preserved-thinking fix ships. Preserved thinking, on models including Claude Fable 5.1 and Claude Fable 5.2, ties each `thinking` block to the prompt, tool set and messages that came before it. A fix altering any of those three parts edits that checked record like any other change, so conversations already under way keep the values they last sent successfully. Some exceptions to this rule exist.